**Can't I just dump my app's message objects to JSON? They're the same thing that gets sent to Claude.**

They may not be. The Claude API's preserved-thinking check, which runs on models such as Claude Sonnet 5.5 and Claude Fable 5.1, requires that the history you send back matches the conversation recorded in each `thinking` block's `signature`. One cause of a mismatch is re-serialization: a lossy round trip through the application's own message types. A dump of those objects hides exactly that change, so the capture can look clean while the real requests differ. Where possible, record at the HTTP layer instead, using an SDK hook, a logging transport or a proxy, so that you keep the JSON actually transmitted.